A tool function may fail, and you may want to catch that before Claude sees the output. With the beta tool runner in the Claude SDKs, which otherwise sends tool results back automatically, you can examine the result first and then either end the loop early or deal with the error in your own code. The helper for this is named `generate_tool_call_response()` / `generateToolResponse()`.